A language-tutoring service uses Sentry's `httpx` integration to watch outgoing calls. Requests to its payment and dictionary providers appear, but requests to Claude made with the Anthropic Python SDK are missing.

The gap comes from the SDK's HTTP library. It sends requests with `httpx2`, an API-compatible fork of `httpx`, so tools that patch `httpx` itself don't see those requests by default. The same applies to OpenTelemetry's `HTTPXClientInstrumentor` and to the mocking tools `respx` and `pytest-httpx`.

One call at startup fixes it, provided it runs before anything imports `httpx`:

```python
import httpx2

httpx2.alias_httpx()
```

After that call, `import httpx` resolves to `httpx2`. The effect covers the whole process, so a single call is enough, and the tutoring service places it at the very top of its entry point.